# Decision guide: does your team need Claude Tag?

Claude Tag brings Claude into a channel of a team workspace such as Slack. Four questions show whether it fits.

**Which account type do you have?**
Claude Tag is available for Team and Enterprise accounts. Check this first, because the remaining questions assume one of the two.

**Where does the context for your requests live?**
If it sits in channel conversations, you may be pasting threads into a Claude chat window and jumping between that window and your workspace. Claude Tag ends both habits. Claude is already in the workspace, following what is said, so it has the context without anyone copying it over.

**Should Claude work with the group or with one person?**
Once added to a channel, Claude keeps up with the whole team in real time. Choose Claude Tag when you want Claude working with everyone in the place where they already work.

**Do your tasks span several sources?**
Complex tasks can be requested directly from the channel. A single message can send Claude to conversation threads, documents and a task tracker:

> "Compile a list of outstanding action items for this week. Check the threads from the last three days in this channel, our meeting notes in Google Drive, and our open Asana tasks."

When your typical request looks like this one, Claude Tag suits it.

**If access is your hesitation:** the product was designed for organizations. How much Claude can reach of sensitive data and tools is fully under the organization's control.